The term "MCP tunnel" covers two distinct setups. One belongs to Claude Enterprise and lets an organization add a private Model Context Protocol (MCP) server to claude.ai as a custom connector for its members. The other is the MCP tunnel on Claude Platform, which is what the Messages API and Claude Managed Agents use. Creating the first does not provide the second; each is set up separately.